Suppose a Model Context Protocol (MCP) client asks for a resource that represents a directory. The server could send back the contents of several files at once, so the client can receive more than one entry in the `contents` array. Version 2026-07-28 permits this without requiring it (MAY), and the directory case is only an example of a general allowance: multiple resource contents in reply to one `resources/read` request.